# Confirming model and platform support before enabling browser use

A request for Claude's browser use tool, which lets Claude work with webpages in a browser your application runs, depends on three things: the model, the platform, and the `tools` entry.

**Step 1: find the model.** The supported models, grouped by version number, are:

- 5-6: `claude-opus-5-6`, `claude-sonnet-5-6`
- 5-5: `claude-opus-5-5`, `claude-sonnet-5-5`, `claude-haiku-5-5`
- 5-2: `claude-fable-5-2`, `claude-mythos-5-2`
- 5-1: `claude-fable-5-1`, `claude-mythos-5-1`
- 5: `claude-fable-5`, `claude-mythos-5`, `claude-opus-5`, `claude-sonnet-5`
- 4-8: `claude-opus-4-8`

The only Haiku model listed is `claude-haiku-5-5`.

**Step 2: find the platform.** Browser use is stable on Microsoft Foundry, on Claude Models on Google Cloud (Google managed and Anthropic managed alike), on Claude Platform on AWS, on Amazon Bedrock together with bedrock-runtime, and on the Claude API.

**Step 3: add the entry.** Put a single object of type `browser_toolset_20260801` in the `tools` array of a Messages API request, and leave out `name`. This Python SDK example uses `claude-opus-5-6`:

```python
import anthropic

client = anthropic.Anthropic()

response = client.messages.create(
    model="claude-opus-5-6",
    max_tokens=2048,
    tools=[{"type": "browser_toolset_20260801"}],
    messages=[
        {
            "role": "user",
            "content": "Open example.com/docs and find the pricing link.",
        }
    ],
)
print(response)
```

That one object stands for the entire Anthropic-defined toolset, so the 27 default member tools, including `navigate` and `read_page`, need no separate entries. Your application then runs the calls that Claude returns against its own browser automation.